Good results on basic cases do not mean good results everywhere: in some scenarios, embedding text as numbers and searching a vector store for similar chunks falls short of what is expected. Improvements are then needed for greater robustness and accuracy. Claude Academy attaches this caveat to the basic five-step RAG (retrieval-augmented generation) implementation taught in its course "Building with the Claude API".